**I added a step that rewrites old turns to fix typos and trim clutter before resending to Claude Fable 5.1. Now some calls fail, mentioning a different conversation. Related?**

Very likely. When Claude Fable 5.1 requests fail with `bound to a different conversation`, the remedy is to keep the conversation history append-only: add new messages at the end and leave earlier ones exactly as they were. Deleting or rewriting earlier turns invalidates the thinking blocks that came after them. The rule covers any harness that edits earlier turns between requests, so apply it even where you haven't seen the error yet. Drop the cleanup step, and send each assistant turn back just as the API returned it.